**Which effort level applies once a summary replaces the history**

Turns that follow a conversation summary fall back to the top-level `output_config.effort` on the request, or to the model's default when that field is unset. The fallback lasts until some later message sets a level. It happens when an earlier level came from a mid-conversation `role: "system"` message that was then summarized by on-demand compaction (Claude Messages API beta, `compact-2026-09-04` header). The `compaction` block holding the summary does not preserve that setting, which is known as per-message effort.